**Q: I have an agent on the Claude API that compares passages across several documents side by side. It reads big files, so tool-result clearing seems like the obvious fix for context bloat. Is it?**

For this workload, probably not. Tool-result clearing (the `clear_tool_uses_20250919` context edit, in beta) drops old tool results while keeping the record that each call happened. That suits large results that the agent has finished with and can fetch again. Side-by-side comparison is different, because the agent needs the earlier results in full while it works on the later ones. It can't re-fetch its way back to a cleared result fast enough, so clearing would force redundant reads of the same files. Skip clearing whenever an agent genuinely needs to see past tool results in full.